Anthropic's migration guide for the 5.2 models is a single guide with two destinations, Claude Fable 5.2 and Claude Mythos 5.2. Its step-by-step instructions cover three starting points: Claude Fable 5.1, Claude Mythos 5.1, and Claude Opus models. Model-specific prompting patterns are covered separately, in Prompting Claude Fable 5.2. Claude Mythos 5.2 is available only to organizations verified through Anthropic's verification programs.